# Checklist: trying a local lazy-auth MCP server in a Claude conversation

With lazy authentication (mixed auth), Claude can connect to an MCP server, list tools and use public tools right away, and sign-in waits until a protected tool is called. This checklist confirms that experience in Claude for a server running on port 3000.

**Before starting**

- Remember that Claude reaches custom connectors from Anthropic's infrastructure, so a `localhost` address is not directly reachable.
- If the app was created with the MCP SDK's `createMcpExpressApp()`, set the `allowedHosts` option. Requests through a tunnel won't succeed without it.

**Open a public HTTPS tunnel** with either command:

```bash
cloudflared tunnel --url http://localhost:3000
ngrok http 3000
```

**Add the connector**

1. In Claude, open the Connectors directory at claude.ai/customize/connectors.
2. Select **Add**, then **Add custom connector**.
3. Enter the tunnel's `/mcp` URL.

**Try both paths**

- Ask Claude to list products, a public request. No sign-in prompt should appear. Connecting and listing tools should have been prompt-free too, since neither reaches the server's authentication gate.
- Ask for your orders, a protected request. The inline **Connect** card should show up in the conversation, and the same call should complete once you have authenticated.

**Shut the tunnel down**

Leave the tunnel running only for the duration of the test. It exposes the local server publicly, and the example Express server for lazy authentication has stub versions of `/authorize`, `/token` and `isTokenValid()` that treat anyone as signed in.